The `states` map in the Claude Managed Agents (beta) TypeScript reference custom tool loop keeps the first processed `user.tool_confirmation` for each call, regardless of who sent it:

```typescript
if (!states.has(event.tool_use_id)) states.set(event.tool_use_id, event.result);
```

As a result, a script able to use an API key, a Claude API access token or a self-hosted worker's cloud credentials can approve its own call. Keep those credentials out of a script's reach. Where that isn't possible, record the user's answer before sending it, and run an `ask` call only if that record allows it.